**Scope of `/build-zoom-meeting-app` in the Zoom plugin for Claude?**

The `/build-zoom-meeting-app` skill, part of the partner-built Zoom plugin in the anthropics/knowledge-work-plugins repository on GitHub, covers five areas of Zoom meeting work:

- Meeting SDK selection and platform routing
- Join/auth implementation planning
- Meeting creation plus join flow design
- Web versus native platform considerations
- Meeting SDK versus Video SDK boundary decisions

Two of the five deal with platforms, two deal with how users join a meeting, and the last concerns where Zoom's Meeting SDK ends and its Video SDK begins.